**Can I add a project rule without quitting Claude Code?**

Halfway through a task I realized Claude keeps reaching for npm when I use pnpm. I figured I'd have to stop the session and edit the config by hand. Is that right?

**Answer:** No, you can add the rule mid-session, and there are two routes. One is to open `/memory` and edit `CLAUDE.md` directly, that being the markdown file where Claude Code's lasting instructions are kept. The other is to ask Claude to "remember" the rule, with a message such as "Remember that I use pnpm, not npm," and it appends the line to the right `CLAUDE.md` for you. Claude getting something wrong twice is the signal that a rule is missing, and one added line addresses it.